**Briefing: L'Oréal's Claude deployment in numbers**

These figures come from the Claude Platform customer case study on L'Oréal's conversational analytics, the applications through which employees put data questions in natural language.

**Company scale.** L'Oréal, described in the case study as the world's largest cosmetics and beauty company, has 37+ international brands in skincare, haircare, makeup and fragrance and operates in over 150 countries. It is positioning itself as a Beauty Tech leader by combining research and innovation with AI, data and digital capabilities.

**Accuracy.** Previous GenAI approaches scored 90% on conversational analytics applications. For the result with Claude, the case study prints two numbers: its summary says 99.9%, and its outcome section says 99%. Anyone citing the result should note which figure they use. The case study adds that the improvement was building employees' trust and confidence to adopt the capabilities at scale.

**Adoption of the internal AI platform.** Claude was deployed across L'Oréal's internal AI platform, whose usage was reported as follows.

| Measure | Figure |
|---|---|
| Daily unique users | 15,000 |
| Weekly unique users | 33,000 |
| Monthly unique users | 44,000 |
| Messages per month | 2.5 million |

The message total was generated across multiple models, so it describes the platform as a whole and not Claude alone.

**Engineering trial.** Between 30 and 50 developers took part in early testing of Claude Code. The case study said this testing was showing promising results for engineering productivity and attached no number to that claim.